Thinking block clearing is a Claude API feature that removes thinking blocks, the records of Claude's reasoning, from earlier turns of a conversation. It cuts spend because blocks that stay in the context would be billed as input tokens. It has two costs: Claude no longer has the cleared reasoning, and the prompt cache misses starting at the first block that was cleared.